**Questions and answers on the Allium plugin for Claude**

*What does the plugin include?*
Its marketplace listing shows three agents (dashboard-builder, docs-expert and sql-expert), one command (`/allium-query`), and six other components: allium-investigation, bridge-analysis, dashboard-design, data-matching, dex-analysis and explorer-visuals.

*Which component deals with exchange data such as Uniswap trades?*
That is dex-analysis, a methodology playbook for analyzing trade, liquidity and pricing data on Allium from decentralized exchanges (DEX) and automated market makers (AMM). Besides Uniswap, it names PancakeSwap, PumpSwap/Pump.fun, Orca and Pendle.

*Does dex-analysis reach aggregators and perp venues?*
Yes. The playbook lists 0x and 1inch as aggregators, and it covers perp DEXs like Hyperliquid.

*Where does a user turn to learn what a column means or whether a chain is covered?*
The docs-expert agent takes questions about Allium itself. Column meanings and chain coverage are on its list, together with what data exists, which table holds that data, which product to use, and how the APIs behave.

*Which component uses `set_dashboard`?*
The dashboard-design component does. It builds Allium Explorer dashboards and updates them with `set_dashboard`, and it is meant for a user who wants a dashboard created, edited, or laid out from Explorer queries.

*How might these parts meet in one task?*
Someone studying Orca liquidity could ask docs-expert which table holds the data, rely on dex-analysis for the method, and have the resulting Explorer queries laid out as a dashboard through dashboard-design.